**Worked example: one launch command, four outcomes in Claude Code**

A developer starts several sessions with `claude --effort ultracode`. Ultracode isn't an effort level of the model; it is a Claude Code setting that makes Claude orchestrate dynamic workflows for substantive tasks at the session's effort level. It requires workflows to be on and a model that supports `xhigh`.

The five levels `low`, `medium`, `high`, `xhigh`, and `max` are available on Fable models, Opus 4.7 and later, Sonnet 5 and later, and Haiku 5.5. Opus 4.6 and Sonnet 4.6 have four, with `xhigh` missing, and other models have no effort levels.

1. **Opus 5.6, workflows on, no cap.** The session starts at `xhigh` with ultracode on.
2. **Sonnet 4.6, no cap.** Ultracode is unavailable, so it starts off. Claude Code uses the highest level that the model and any cap allow, up to `xhigh`, which here is `high`.
3. **Opus 5.6, workflows turned off, no cap.** Ultracode again starts off, and the level is `xhigh`.
4. **Opus 5.6 with an effort cap of `high`.** On v2.1.284 or later, ultracode stays on at the capped level. Before v2.1.284, a cap below `xhigh` made ultracode unavailable. On those older versions, enabling ultracode also forced `xhigh`, and picking any other level switched it off.

Later the developer connects to the first session from a phone through Remote Control and lowers the level with the effort control. That change affects this session only, and the same holds for a browser connection. A level set with `/effort` in a `-p` run is likewise limited to its own session.